Staff at a pet-supply subscription service plan to read their support bot's conversation records from their own bucket. The developer wants one screen that confirms the destination before customers arrive.

With Enterprise Frontier Safeguards (EFS, beta) on Claude Platform on AWS, **Safety Case and Transcript storage** sets where Anthropic sends Transcripts and Safety Cases for your team to read. To verify it, open the Claude Console Workspaces page (platform.claude.com/settings/workspaces), select the workspace and find **Cases, transcripts** under **Data retention**.

- It shows the bucket selected under that setting: this check passes.
- It is missing or shows another bucket: contact your Anthropic account team before sending real traffic.
- It reads **Not copied to your storage**: go to the workspace's Data retention page, select the bucket under **Safety Case and Transcript storage** and click **Save**.